**Relinking a GitHub organization in Code Review**

After unlinking a GitHub organization and then linking it again, one Code Review setting needs to be switched on again by hand, because the unlink turned it off and the relink leaves it that way. The setting is All repositories. This behavior was part of the Claude Code release of November 6, 2026, version 2.1.319.